**Q: Webinar join through the Zoom web SDK fails with 3000. What's missing, and are there related codes?**

You are missing an email address. Code `3000` is EMAIL_REQUIRED: a webinar needs an email, so provide `userEmail` in the join params. The Zoom Meeting SDK for Web error-code reference in the Zoom plugin for Claude, from Anthropic's knowledge-work-plugins repository, groups it with three other registration and login errors:

- `3099` REGISTRATION_REQUIRED: the meeting requires registration. Get the `tk` token from the registration API.
- `3100` LOGIN_REQUIRED: a Zoom login is required. Provide a ZAK token, which is what makes the join authenticated.
- `3624` HOST_EMAIL_REQUIRED: the webinar needs its host or alternative host. Use host credentials to start it.